# A conversation about building a plugin catalog page

*Two engineers are planning an internal catalog that uses the Claude Enterprise Plugins API.*

**Mara:** Do we need a call per plugin to fill each card?

**Ilan:** No. A plugin object covers plugins in organization marketplaces and in members' personal ones. Its `display_name`, `description`, `manifest_version`, `content_scan`, `components`, and `reach` describe the served version, so `GET /v1/organizations/plugins` already shows what members are getting.

**Mara:** I sized the description column at 500 characters, the manifest limit.

**Ilan:** That limit applies to an uploaded manifest. The API's `description` can be the full description of one of the plugin's skills instead, which can run longer. It can also differ from `.claude-plugin/plugin.json` in the downloaded files.

**Mara:** Then I'll widen it. What about the contents list?

**Ilan:** Each entry in `components` has `type`, `name`, and `description`. The types are `skill`, `mcp_server`, `command`, `agent`, `hook`, and `cli`. Entries arrive in that type order and then by name, so we can render them as received.

**Mara:** Some rows have no description.

**Ilan:** MCP servers, hooks, and CLIs always have a `null` description. Their names also mean particular things: the manifest key for an MCP server, the event it runs on for a hook, and the executable's name for a CLI. If `components` itself is `null`, the components were not recorded, so the card should say that instead of claiming the plugin is empty.

**Mara:** And the badge for `reach`?

**Ilan:** Four cases: `contained`, `privileged`, `remote`, or `null` for unclassified. A plugin that declares an MCP server or a CLI is an example of `remote`.